A one-off job that analyzes a contract with Claude should remove its upload when it finishes, because Claude Files API files persist until deleted or until an optional expiry. In Python, the job begins by creating the client and storing the PDF, sends its Messages API requests with the new ID, and finishes with a cleanup call.

```python
import anthropic

client = anthropic.Anthropic()
uploaded = client.files.upload(file=("contract.pdf", open("contract.pdf", "rb"), "application/pdf"))

# client.messages.create(...) requests go here, each with
# {"type": "document", "source": {"type": "file", "file_id": uploaded.id}}

client.files.delete(uploaded.id)
```

That closing step, `client.files.delete(uploaded.id)`, costs nothing, since upload, list and delete operations are free.